**Does setting `strict: true` on a tool change the data retention picture compared with asking Claude for JSON output?**

No. Strict tool use runs through the same grammar pipeline as JSON outputs, so both structured outputs features share one status on `/v1/messages`: eligible for zero data retention (ZDR), on a qualified basis.

Two qualifications apply. Restrictions exist for Covered Models, and the JSON schema itself is cached for up to 24 hours since its last use.

Your prompts and Claude's outputs aren't retained beyond the API response, with these exceptions: when a model's own data retention requirements apply, or when retention is needed to comply with law or to combat misuse.